Claude Mythos 5.2, Claude Opus 5.5 and Claude Sonnet 5.5 became available to verified U.S. public sector security teams for cyber defense work in AWS GovCloud (US), according to an Anthropic announcement dated November 30, 2026. The three models are reached through Amazon Bedrock. "Verified" refers to Anthropic's Cyber Verification Program, the program through which organizations apply for this access.